A film production app scouts shooting locations with a lead Claude agent and several helper agents, and producers need the shortlist before a morning call. The developer would like working code for putting the whole group under time pressure.

The Claude Cookbook has a recipe for this, "Multi-agent teams under latency pressure and budgets", at `patterns/agents/latency_multi_agent.ipynb` in the `anthropics/claude-cookbooks` repository on GitHub. It applies two changes to a team of agents: a message saying that time matters, and the elapsed time shown on every request.

One observation matters for a team design: in Anthropic's own elapsed-time measurement of a team, the lead agent rarely started helpers. The developer should log how often the scouting lead delegates. The score also needs checking, since a single Claude Opus 5.5 agent at `medium` effort averaged 4.1 points lower on DRACO research tasks with both changes.